**Q: We ship the same Claude integration on Vertex AI and Microsoft Foundry. Do I lose structured outputs once I leave the first-party API?**

No. Structured outputs and strict tool use are generally available on Google Cloud Vertex AI and on Microsoft Foundry, just as they are on the first-party Claude API, Claude Platform on AWS and Amazon Bedrock. The restriction to check concerns the model and the organization. In a CMEK organization, Claude Fable models and Claude Mythos models can't use structured outputs or strict tool use. If your organization is one of those and your integration calls a Fable or Mythos model, neither feature is available for those calls.